**Q: I saved my letter as `notification.txt` in the templates folder for the Prior Authorization Review skill. It should get picked up since it's in the right place, shouldn't it?**

No, that file won't be recognized. The Prior Authorization Review skill in the anthropics/healthcare repository needs a decision type keyword in the file name, and `notification.txt` has none. `template.txt` fails for the same reason. These names are recognized:

- `medicare_approval_letter.txt`
- `commercial_denial_template.txt`
- `medicaid_pend_notification.txt`
- `approval.txt`
- `deny_letter.txt`

The words "notification" and "template" are fine within a name, as two of those examples show, provided that a keyword for approval, denial or pend appears too. Rename your file to include the keyword for the decision that the letter covers.